**`$.agent.call` at `tool.judge`**

Under Claude Code's sec-default mod, a person's plugin's allow of its own `$.agent.call` passes `tool.judge`, the event before auto mode's classifier, with no second run. The exceptions are a call that repeats one of the model's or another plugin's that was not allowed, one that writes or names a settings file, and one that writes a listed mod. An organization's `append` hook on `tool.judge` does not hold over that allow, but its `tool.check` and `tool.call` hooks do. `allowManagedModsOnly` is the control over such a mod.